**Release pipeline on the Plugins API: function and requirements**

A release pipeline built on the Plugins API uploads each tagged plugin build from CI and decides when that build is served to members. It needs an organization-owned plugin that lives in a `manual` marketplace, since a marketplace synchronized from Git takes no uploads. Its Enterprise Admin API key must hold both `read:plugins` and `write:plugins`. The Plugins API is offered only to Claude Enterprise organizations; Claude Platform (Claude Console) organizations and organizations with HIPAA readiness enabled cannot use it.